**Data freshness on Get Chat Project Usage**

Get Chat Project Usage (`GET /v1/organizations/analytics/apps/chat/projects`), a beta Claude API endpoint for Claude Enterprise organizations that requires the `read:analytics` scope, does not report activity immediately. Its data typically becomes available with a 1-day lag, and the lag varies by query. Figures may also be revised by a few percent over the following days. When a request asks for a date that is too recent, the error names the latest day that is available.